A founder who delegates too much too quickly, particularly to AI-automated systems, risks critical decisions being made without context that only they could supply; one who waits too long can become a bottleneck. Between those errors lies a two-step job: take the systems created at the Launch stage, mature them until they are fully trustworthy, and then really trust them. Anthropic's guide "The Founder's Playbook: Building an AI-Native Startup" presents this as the Scale-stage challenge of delegating the operational layer.